**How self-driven waits, errors and stops appear in Claude Code session state**

A Claude Code background session that is waiting on CI, or sitting between `/loop` iterations, is labeled the same as one in the middle of a turn: its `state` is `working`. To find out whether the process is active right now, check whether `status` reads `busy`. A task that ended in an error is labeled `failed`, while a session that was stopped is labeled `stopped`.

```bash
claude agents --json --all
```

This agent view command (research preview) prints both fields, `status` only while the process is alive.